A sudden wave of similar support tickets calls for several follow-up steps: a Jira issue has to be filed, engineers need a Slack alert, and affected customers should hear that the problem is being worked on. After the fix ships, the related tickets need closing, with a note on what went wrong. In the incident triage example from Anthropic's case study on Zendesk, a Claude-powered Zendesk custom agent spots the wave and carries out every one of these steps.